# Questions and answers: product-specific details in remote session transcripts

The Compliance API's remote session endpoints serve transcripts to Claude Enterprise organizations. Coverage differs by product.

**Why does the first `user` message of a project session start with `<session-context nonce="...">`?**
In the new projects experience and in Claude Tag, Anthropic places some text for Claude between XML-style tags inside a `text` block. This tag carries instructions and context for the session, a project's instructions and memory being examples. It normally comes at the start of the first `user` message, and sometimes it is the entire message. You will see the `nonce` attribute again on the closing tag.

**What is `<system-note>`?**
It is the other such tag. It contains a note for Claude, such as what changed in the session or how a message should be handled.

**Do a project's sessions outlive the project?**
No. When a user deletes a project in the new projects experience, the sessions of its conversation and threads go with it. The project's remote sessions are also deleted when the project is deleted through the Compliance API.

**Can Claude Tag transcripts replace Slack history?**
They cannot, because Claude does not receive every Slack post. An organization that needs all posts should retain its own Slack history.

**Why is Claude's half of a Claude Duet voice call absent?**
Claude Duet sessions are returned in beta, and their transcripts omit Claude's side of voice calls. Other omissions include the following:

* Memory and internal tools, plus inputs and results for many other tools
* Banners with helpline or election information
* Turns Claude took earlier in a session that was later moved from another product

The list gives examples of omitted content and may not be complete.